A finance lead at a game studio asks why the marketing team wants budget for so many ad ideas when only a couple will be kept. Anthropic's case study of Sett, a maker of AI-built playable ads, gives the reasoning. Mobile game studios cannot predict which ad creative will win, so the only solution it names is to explore widely, testing dozens of concepts to find the few that drive performance. The obstacle is cost and time. A playable ad, an interactive mini-game that shows a game's appeal in seconds, is slow and expensive to make well, and producing a single one manually can take a month or more. Testing dozens at that pace is the bottleneck Sett addresses.